**Forum thread: "I log `usage` on every Claude API call. Can I report savings in dollars?"**

**Post.** Our agent writes `response.usage` to a table after each request. I total the top-level counts and guess that thinking is half of output. Finance wants a dollar figure for each optimization. Is my table good enough?

**Accepted answer.** There are two fixes to make in the table and one limit on the report.

First, stop guessing at thinking. Where a response carries `usage.output_tokens_details.thinking_tokens`, that value meters thinking spend directly. Handle its absence explicitly, because the reading exists only on responses that include the field. In Python, with each logged `usage` saved as a dict:

```python
def thinking_tokens(usage: dict):
    details = usage.get("output_tokens_details") or {}
    return details.get("thinking_tokens")  # None when not reported
```

Second, check `usage.iterations`. A request that triggers a server-side step, such as compaction, lists that step's tokens there. For those rows, sum across the iterations. Totals built from the top-level counts alone are the wrong basis.

As for dollars, the unit of a savings ceiling (the most an optimization could save) follows the evidence:

- Usage and cost reports support a dollar range labeled `measured`.
- App-side `usage` logs, or a bill total that someone reports, support a percentage of the current bill.
- Reading code alone supports only relative buckets such as "largest / medium / small".

Your table is in the second group however clean it becomes. Give finance percentages, with dollars only in a parenthetical of the form "(~ $Y at your reported $X/mo)". Dollar ranges as the claim require pulling the usage and cost reports.